**Finding injection flaws, hardcoded secrets and insecure patterns in Claude Code**

Injection flaws, hardcoded secrets and insecure patterns are examples of problems that can be checked for each time a file is edited in Claude Code. The check is automatic and relies on static analysis, which inspects code without executing it. The engine that performs it belongs to Semgrep, and the Semgrep plugin from the claude.com plugin marketplace is what builds that engine directly into the Claude Code workflow.